**Q: I'm new to prompt caching on the Claude API. My app needs to slip Claude a short note partway through a long chat. Where can I put it without paying to cache everything again?**

Two places worked in Anthropic's October 2026 Messages API test: a mid-conversation system message, or a status line at the end of the newest user turn. The test covered Claude Fable 5.1, Claude Opus 5.5, Claude Sonnet 5.5, and Claude Haiku 5.5, with no tools, adaptive thinking, the 5-minute cache, a system prompt breakpoint, and automatic caching. Adding 25 tokens in either spot read all 101,000 cached tokens and wrote only the new text. Keep the note out of the system prompt itself, where the same 25 tokens forced a full rewrite.